Each Anthropic-schema tool on the Claude API maps to one common operation:

- `bash` runs shell commands.
- `text_editor` edits files.
- `memory` manages scratchpad memory.
- `computer` controls a desktop.
- `browser` controls a browser.

Anthropic publishes the schema for each of them. Execution is another matter: for all five, the application handles it, and Anthropic does not run the operation.